Hikers using a trail-itinerary planner often lose signal while a multi-day plan is being written. The app keeps what arrived and wants Claude Opus 5.6 to finish the rest. Sending the partial plan back as the final assistant message is a prefill, and on Claude 4.6 and later models and Claude Mythos Preview that request gets a 400 error.

The Claude API pattern that replaces it moves the continuation into the user message and includes the final text of the interrupted response:

```text
Your previous response was interrupted and ended with `[previous_response]`. Continue from where you left off.
```

The app fills `[previous_response]` with the last text it received. The same move serves for continuing a partial completion or extending an earlier generation from where it ended, such as adding to a plan that stopped short.